A university lecture-capture technician collects what professors present on screen during Zoom classes. Most of them show still slides, though one physics professor plays moving simulations. He wants suitable settings for each.

For Zoom RTMS screen share, the media-types reference in the Zoom plugin for Claude ties the frame rate to the content: 1-5 fps for static content and 15-30 fps for animations. The supported codecs are JPG (5), PNG (6) and H.264 (7). The resolutions are SD (1), HD 720p (2), FHD 1080p (3) and QHD 2K (4).

The plugin's example for static slides uses JPG, HD and one frame per second:

```javascript
const deskshareParams = {
  codec: 5,         // JPG (good for static slides)
  resolution: 2,    // HD
  fps: 1            // Low FPS for slides
};
```

That covers the slide lectures. For the physics simulations, he raises `fps` into the 15-30 range.